`/code-modernization:modernize-verify` is a command of the code-modernization plugin for Claude Code, published in the anthropics/claude-plugins-official repository. It re-checks, independently, that the modernized code of a system behaves like the legacy code. Each module receives exactly one verdict: **PROVEN**, **PARTLY PROVEN** or **NOT PROVEN**. The command takes the name of the system and, optionally, one module:

```
/code-modernization:modernize-verify <system> [module]
```